**My tech lead wants to see how Anthropic tested Claude Sonnet 5.6 for safety before we adopt it. Would the launch post have that, or is there something else?**

Send your lead the system card. That is the document where Anthropic records its safety evaluations of Claude Sonnet 5.6 (`claude-sonnet-5-6`) and its deployment decisions for the model. It lives at https://www.anthropic.com/document/claude-opus-5-6-sonnet-5-6-system-card

The announcement is a different resource: it is the launch post on anthropic.com for Sonnet 5.6, which was released on December 21, 2026, and it sits at https://www.anthropic.com/claude-opus-5-6-and-sonnet-5-6. For a review focused on safety testing and on what Anthropic decided about deploying the model, the system card is the one to read.